**Optional headers when fetching a memory store on Amazon Bedrock**

When a client retrieves a Managed Agents memory store, the named container for agent memories, through the beta Amazon Bedrock endpoint `GET /anthropic/v1/memory_stores/{memory_store_id}`, it may add two headers, and neither one is marked as required. One takes a single string, such as `2026-10-21`, and is called `anthropic-version`. The other takes an array of AnthropicBeta values, such as `managed-agents-2026-04-01`, and is called `anthropic-beta`.